**At what point in our provisioning flow should a new claude.ai project get its cost code, and what's the call?**

As early as you can, before anyone starts working in it. Claude Enterprise reports count a project tag only from the moment it is set, so earlier usage doesn't land under that value.

Setting a tag and changing one use the same request in the beta Admin API. Pass the project ID and a map of tag key names to values. In Python:

```python
import anthropic

client = anthropic.Anthropic()

project_tags = client.beta.organization.apps.projects.tags.update(
    "claude_proj_01KGp4eZNug9ri4kE35RSppq",
    tags={"cost_code": "CC-4410", "team": "research"},
)
```

The Enterprise Admin API key in `ANTHROPIC_API_KEY` needs the `write:project_tags` scope, and the SDK adds the `ce-project-tags-2026-10-09` beta header.